**Spacing rule for async tool results**

Async tools on the Claude API let one custom tool call receive several `tool_result` blocks over time: a running result first, then late results. Any two results for the same call must have a response from Claude between them. If output becomes ready while a request is still in flight, the application holds it and includes it in the message that follows that request's response. Adding another `user` message right after the first one doesn't satisfy the rule, since the API merges consecutive `user` messages.